How can a developer tell whether the list of Claude API call sites to fix for Python SDK 1.x is complete? Most of the required changes from 0.x are mechanical, which makes them easy for static analysis to spot. Install `anthropic` 1.x first, then run `mypy` or `pyright` and compare the reported errors with the list. The type checker catches nearly all needed edits, not every one, so it cross-checks the inventory and does not replace it.